Before an admin switches on just-in-time (JIT) provisioning or directory sync (SCIM), the two ways members are added to a Claude Enterprise organization, one piece of setup has to be finished. The requirement applies per organization, so a company running several completes it for every one of them. That earlier step is configuring single sign-on (SSO).